**The big-window option appears without any credits**

Rafael works at a company that routes Claude Code traffic through an internal LLM gateway, set with `ANTHROPIC_BASE_URL`, the variable that changes where requests are sent. He is still signed in with his claude.ai account, has no usage credits, and is surprised that `/model` offers Sonnet 4.6 with a 1 million token window.

Claude Code checks plan requirements for the `[1m]` model variants only when it connects directly to the Anthropic API. When `ANTHROPIC_BASE_URL` points at an LLM gateway and the saved claude.ai login remains the active credential, it skips the usage-credit check. The `[1m]` choices stay listed in `/model`, and the gateway determines whether a request goes through.

Seeing the option is therefore no guarantee. Rafael can select it with `/model claude-sonnet-4-6[1m]`, and the gateway decides the outcome. Versions before v2.1.229 rejected `/model sonnet[1m]` in this setup when credits couldn't be confirmed.